**A `500`, a `400` and a dropped socket compared**

Three first attempts at renewing a Linked billing customer's token (Claude Platform OAuth, beta) can go wrong differently. A `500` might follow a refresh that worked, and so might a transport failure after connecting; Anthropic's Python sample treats both as lost. A `400`, like everything below 500, is never lost, and neither is a connect error or connect timeout. Among server errors the single exception is a `503` showing both refusal marks, the `retry-after` header and `"type": "error"` at the body's top level. The status check is `is_lost()`:

```python
if response.status_code < 500:
    return False
refused = (
    response.status_code == 503
    and error_body(response).get("type") == "error"
    and "retry-after" in response.headers
)
return not refused
```